Asking for campaign results, a metrics summary, a performance analysis or a marketing report is enough to set off one skill in Anthropic's Marketing plugin, with no command required. Users who prefer an explicit command can type it and supply a reporting window or campaign, following the hint "<time period or campaign>". Either path leads to the performance-report skill from the knowledge-work-plugins repository, whose command is `/performance-report`.